**What an MCP server returns for an unknown tool name**

A client that asks a Model Context Protocol (MCP) server for a tool it does not have gets back a standard JSON-RPC `error` object, for example:

```json
{
  "jsonrpc": "2.0",
  "id": 3,
  "error": {
    "code": -32602,
    "message": "Unknown tool: invalid_tool_name"
  }
}
```

Server errors, and malformed requests that do not satisfy the CallToolRequest schema, are also delivered as JSON-RPC errors. A language model has a lower chance of correcting these problems, because they concern the structure of the request. MCP version 2026-07-28 groups all three under the term protocol errors.